The Ivo plugin for Claude has account requirements. A user needs a paid Ivo account, that account must have Intelligence access, and the user must hold permission to the relevant contract rooms. To connect Claude to Ivo, the user supplies the MCP URL of their Ivo workspace and authenticates with OAuth.